**Question (tech lead, brief):** Code review rule for tools that move money or ship to production. Claude Messages API, async tools. What do I require?

**Answer:** Require two things of every handler for a risky step, such as a deploy, refund or payment.

1. It refuses the call until the application's own records show that the approval or check passed.
2. It takes the step's values from the application's own records.

Both matter because of how async tools work: your application answers a slow call with a `tool_result` marked `status: "running"`, and Claude carries on until the real result arrives later. The risky call can therefore come early. The first rule decides whether the step runs at all, and the second decides which values it uses.